**Q: My app draws a progress checklist from the agent's `TodoWrite` calls, replacing the list each time. Since updating the TypeScript Agent SDK, the checklist stays empty. What changed?**

Version 0.3.142 of the Claude Agent SDK for TypeScript switched headless and SDK sessions from `TodoWrite` to the Task tools: `TaskCreate`, `TaskUpdate`, `TaskGet` and `TaskList`. The switch was a breaking change, and `TodoWrite` had been deprecated since version 0.2.136.

Your rendering logic has to change along with the tool names. Replacing a snapshot list on every call no longer fits. A consumer of the Task tools should accumulate by task ID, keeping one entry per ID and updating that entry as further tool calls for the task arrive.